There are no workspaces on Amazon Bedrock (bedrock-runtime included) or on Claude Models on Google Cloud (Google managed). A credit token that a refusal returns on those platforms is therefore tied to the identity of the caller. The token belongs to fallback credit, a beta feature for retrying refused Claude requests on a fallback model. Besides those platforms, the beta is offered on Microsoft Foundry, Claude Platform on AWS, Claude Models on Google Cloud (Anthropic managed) and the Claude API.